**Can I keep my agent setup in files instead of creating everything by hand?**

*I'm new to Anthropic's command-line tool. Our agents and environments were created one at a time, and nobody remembers how. Is there an infrastructure-as-code option?*

Yes. Version 1.30.0 of the Anthropic CLI (`ant`), released 2026-09-03, added the `ant apply` command, which manages resources as code. At that release it covered five kinds of resource: agents, skills, environments, memory stores and deployments.

```
ant apply
```

Versions before 1.30.0 do not have the command, so upgrade first if yours is older. Vaults were not in the original list. They joined `ant apply` in version 1.34.0, released 2026-09-18.